**Splitting long work into shorter requests**

A worker process might be allowed far less than 60 minutes per call, while the Claude response that it needs could take longer to produce. The fix is to make the API pause the turn earlier, so the worker can collect the complete blocks and a resumption token and continue in another request. The control for this is the server timeout, which the developer shortens whenever a request can't last 60 minutes. It applies to Resumable Messages, a beta feature switched on with the `resumption-2026-10-08` header.